**Which models qualify on bedrock-runtime**

A language-practice app holds hour-long conversations with learners and reaches Claude through Amazon Bedrock (bedrock-runtime). Its developer wants old dialogue condensed mid-lesson with no interruption and needs to confirm that her model, Claude Sonnet 4.6, can do it.

It can. Background compaction requests a summary while the lesson proceeds, then puts the summary block in place of the older messages. On bedrock-runtime the feature is in beta, reached through the InvokeModel API with `compact-2026-09-04` in the request body. Supported models there are:

- Claude Fable 5.2, 5.1 and 5
- Claude Mythos 5.2 and 5.1
- Claude Opus 5.6, 5.5, 5, 4.8, 4.7 and 4.6
- Claude Sonnet 5.6, 5.5, 5 and 4.6
- Claude Haiku 5.5

Should she consider switching, Claude Mythos 5 and Claude Mythos Preview are not listed for this feature on bedrock-runtime.